**Why does PHP throw "Unknown named parameter" when I build a Managed Agents text block after upgrading Anthropic's PHP SDK?**

You are probably still passing `type:` to `with()`, which no longer accepts it. In the PHP SDK for Claude API version 2026-10-21, a required `type` property with one possible value is a string that defaults to that value. Most such classes are Managed Agents classes under `Anthropic\Beta`.

```php
// Before
ManagedAgentsTextBlock::with(text: 'Hello Claude!', type: Type::TEXT);

// After
ManagedAgentsTextBlock::with(text: 'Hello Claude!');
```

Review positional calls as well. Because the `type` parameter was removed from `with()`, each argument that followed it shifts up one position.